**Adding a second environment to a self-hosted Claude Managed Agents deployment**

Suppose your self-hosted Claude Managed Agents server already runs sessions in one environment, and you want another for a new group of sandboxes. The credential questions that come up have short answers.

**Which tool creates the environment?** The admin CLI, `cma-server-admin`, creates environments and their environment keys. It runs on Linux (x86-64 and Arm) and on macOS with Apple silicon.

**How does the admin CLI authenticate?** It uses the server API key, which setup generated. Your applications and the `ant` CLI hold that key for the same purpose: authenticating their requests to the server.

**Can the new workers use the first environment's key?** That key won't cover them. An environment key authenticates a single environment's work queue along with that environment's sessions. Workers, the programs that poll the server and run the agent's shell and file tools, need the key of the environment that they serve. A worker is either an `ant beta:worker` command or an SDK worker.

**Do the new workers need access to the model provider?** They don't need the inference credential. The server makes the model calls, and it authenticates them with an inference credential that it holds itself. Applications can do without that credential as well.

**Does the environment show up in model traffic?** It does when the inference provider is the Claude API. A call to the Claude API carries the conversation so far, with tool inputs and results, plus the session's ID, the ID of that session's agent, and the ID of that session's environment.

A second environment doesn't separate trust levels. In self-hosted Managed Agents, each trust level needs a deployment of its own.